**When a Bedrock session exists even though its sandbox never started**

A Claude Managed Agents session on Amazon Bedrock can be created without its sandbox having started. This happens under two conditions together: the session includes an `s3_mount` or `s3_object` resource, and the creation request includes `initial_events`. In that case the API attempts to start the sandbox and returns without waiting on the result. The behavior belongs to the beta Create Session endpoint, POST `/anthropic/v1/sessions`.